Managing which users belong to a Zoom Contact Center region involves two API endpoints, each with its own OAuth scope in the granular scopes reference of the partner-built Zoom plugin for Claude. Seeing who is in a region goes through List a region's users, and placing people in it goes through Assign users to a region. Their scopes, in that order, are:

```
contact_center:read:list_region_users:admin
contact_center:write:region_user:admin
```